Hana is implementing the browser side of an agent that checks a school's timetable portal. She reaches the action that shows the model what is on screen and wonders which options her handler must parse.

There is only one option. In the Claude Messages API browser toolset, the `screenshot` action captures the current browser viewport, and its input, `BrowserScreenshotInput`, has a single field: an optional `tab_id`. When it is left out, the action applies to the active tab, so an empty input is valid:

```json
{}
```

The capture matters for other actions too. Coordinate targets used for clicking are measured in viewport pixels, the same frame as a full-viewport screenshot. If Hana's agent needs a closer look at one part of the timetable, the separate `zoom` action returns a cropped, scaled-up image of a chosen region.